The retirement step closes a Claude Platform migration from a legacy workspace key to a personal or service account key. It has three parts, done in order. Open the API keys page of the Claude Console (`platform.claude.com/keys/api-keys`) and disable the workspace key. Check that the integration's Claude API requests keep succeeding. Then delete the old key. Disabling can be reversed with **Re-enable**, except while **Allow creating new API keys** is turned off. Deleting is permanent, and it comes last in the sequence.